**I'm nervous about letting an AI near our payments. Am I right that the Orla Finance Ai Recipes skills won't pay anyone unless I agree?**

That matches what the listing says. Orla Finance Ai Recipes is a plugin on the Claude marketplace that offers finance recipes as skills, and its listing states: "No skill moves money or sends anything without your yes." The statement covers two kinds of action, moving money and sending anything, and makes both conditional on the user's agreement. It is worded to apply to every skill in the plugin, which includes the ones that deal with payments and correspondence, such as orla-recipe-bills-due for deciding which supplier bills to pay and orla-recipe-bank-request-reply for answering a bank's request for information.